**PowerShell tool fields in PreToolUse input**

The `PowerShell` tool in Claude Code executes PowerShell commands, and its availability varies by platform. The `tool_input` that a `PreToolUse` hook receives for it has the same fields as the Bash tool:

| Field | Type | Meaning |
| :- | :- | :- |
| `command` | string | The PowerShell command, such as `"Get-ChildItem -Recurse"` |
| `description` | string | Optional description of what the command does |
| `timeout` | number | Optional timeout in milliseconds |
| `run_in_background` | boolean | Whether to run the command in background |